Approving requests for a higher spending cap works fine in the tool that an animation studio's developer wrote for Claude Enterprise. Showing the queue of waiting requests does not, so she has been copying them in by hand.

Her Enterprise Admin API key holds `write:spend_limits` alone. On these keys, permission to change something does not imply permission to see it: write and delete scopes don't cover read endpoints. To call the read endpoints too, the key must also hold the matching read scope. Here that is `read:spend_limits`, which reads members' increase requests. The same pairing applies elsewhere, as with `read:plugins` alongside `write:plugins`.

One scope breaks the pattern. `write:ip_allowlist` both reads and replaces the organization's IP allowlist, so it needs no read partner; the IP allowlist endpoints are in beta. She asks the primary owner for a key with both spend limit scopes.